`lumnia-requests` is a component of the Lumnia plugin for Claude. Its description says to use it when the user wants outside legal help or asks about their Lumnia requests, which it also calls RFPs (requests for proposals). The activities it names include drafting a request for law firms, answering Lumnia's questions, reviewing and editing the request, and approving it.